**`gateway_auth_source=entra` in the Claude Office add-in manifest**

`gateway_auth_source=entra` is a setting for the Claude Office add-in manifest, which the `build-manifest.mjs` script in the `claude-for-msft-365-install` plugin generates. With it set, the add-in sends the user's Microsoft Entra access token directly as `Authorization: Bearer` on every call to the organization's LLM gateway, and silently re-acquires that token before it expires. The setting is intended for gateways that already validate Entra JWTs, checking the `aud` and `scp` claims against their own API resource. Such a deployment needs no separate `gateway_token` and no bootstrap hop, and users get zero-input single sign-on: they open the add-in and start chatting.